**Access Transparency is on, but all transparency log calls give 404. Broken?**

Probably not. Enabling Access Transparency does not by itself create your organization's transparency log, the beta, signed append-only record of Access Transparency events served by the Claude Compliance API. The log comes into existence when the first Access Transparency event is recorded for your organization after enablement.

Before that first event, `404` is the expected response from every one of the log's endpoints. If you enabled the feature recently and no event has been recorded since, there is simply no log to read yet. A verification job should allow for that state.